**Four outcomes for a batched request in C#**

Of the 300 course blurbs that a community college sent to Claude in one submission, the import log accounts for only some. The developer's loop has a branch for success and a branch for failure, and she wonders what else a result could be.

The Message Batches API takes many requests as one batch, and in the Anthropic C# SDK each result's `item.Result` is inspected with four methods, one per outcome: `TryPickSucceeded`, `TryPickErrored`, `TryPickCanceled` and `TryPickExpired`. Her loop covers the first two:

```csharp
await foreach (var item in client.Messages.Batches.ResultsStreaming(batch.ID))
{
    if (item.Result.TryPickSucceeded(out var ok))
        Console.WriteLine($"{item.CustomID}: succeeded");
    else if (item.Result.TryPickErrored(out var failed))
        Console.WriteLine($"{item.CustomID}: errored");
}
```

A canceled or expired request matches neither branch and prints nothing. Adding branches for `TryPickCanceled` and `TryPickExpired` gives every blurb a line in the log.